# Design note: what survives when a Claude Desktop on 3P feature is switched off

Several boolean managed-configuration keys in Claude Desktop on 3P preserve a feature's main objects when set to off, while changing what can be deleted around them. Each change should be checked before a key is flipped.

**`projectsEnabled` ("Allow projects", since 4.4212.0).** This key lets users group chats and tasks into projects. Off hides the projects, which reappear when it is on again. During the gap their tasks and chats are listed ungrouped, and **Free up space** deletes old ones, taking the files that Claude saved in them.

**`projectCoordinatorEnabled`.** With the project coordinator off, projects and tasks stay with their owners, and project chats can be read but not written to. **Free up space** then deletes a thread's files when it deletes the thread. Scheduled tasks go on running, even in paused projects, unless `scheduledTasksEnabled` is off.

**`scheduledTasksEnabled`.** Existing scheduled tasks are kept and run again once the key is back on. For as long as it is off, however, they stop shielding their project's chats and tasks from deletion under a retention period.

**`incognitoChatsEnabled`.** Incognito chats, which stay out of a user's history, memory, and search, follow another pattern because deletion is built in. A chat on the user's computer goes when Claude quits or restarts (after a crash, the next time that user starts it), or after 30 unused days, a period that `chatSessionRetentionDays` replaces if set. Disabling the key prevents new incognito chats and does not rescue existing ones, which are deleted all the same.